To see which edit Claude suggested and which one was accepted, a user can follow the traceable ID that links every change back to its conversation. The books themselves stay in QuickBooks, where plugin actions are logged. What gets shared with Claude is the user's decision, and disconnecting is possible whenever the user wants. These controls belong to the QuickBooks in Claude plugin.